**Q: Our shopping sessions pile up big search results. I figured the commerce-agents loops prune old tool results from the history to save space. Don't they?**

They do not. The loops in anthropics/commerce-agents never edit or drop an earlier message. The `commerce-prompt-caching` skill gives two reasons: the models that sign their thinking blocks require it, and it keeps the messages span a cache read. Trimming old tool results client-side would invalidate every later thinking block and break the messages span.

A session instead runs on the model's context window. A turn that goes past the window ends with a notice, `reply_notice` in `commerce_common/turn.py`. For long sessions there is a server-side option, the beta `clear_tool_results_above_tokens` setting.